Claude Platform on AWS belongs to a group of three platforms with identical PDF availability; the other two are the Claude API and Claude Models on Google Cloud (Anthropic managed). On each, PDF support, which is Claude's reading of a document's text and visual content, is available for all models in the Messages API and for all models in Managed Agents. None of the three carries the "base64 sources only" note that applies to Amazon Bedrock.